The first line of a prompt to Claude is the most important part of the entire request. It sets the stage for everything that follows, and getting it right can dramatically improve the results. The Claude Academy course on Claude with Google Cloud's Vertex AI teaches this in its lesson on being clear and direct. In that lesson, an opening such as "Write three paragraphs about how solar panels work" names the task for Claude at once.